"It beat our old setup" is all the evaluation memo says about a fleet-maintenance agent in which one Claude model writes work orders and a stronger one is consulted on hard cases. The reviewer asks what it was compared with.

For a two-model pairing on Claude Platform, two baselines make the comparison fair, both measured on the company's own workload. One is the same model at lower effort. The other is the next model down running alone. Comparing score and spend across these runs shows whether the second model earns its cost.

The result also has a shelf life. This design is the advisor strategy, in which a smaller executor model runs the loop and escalates on demand. Model releases move both the capability gap and the price ratio between the two models, so the pairing should be rechecked at every release.